Tomás writes a helper for the Anthropic C# SDK that turns on an experimental feature by setting a request header. A tester reports that the other experimental features she had asked for vanish whenever the helper runs.

He overwrote a header that holds a set. Per the CLAUDE.md contributor guide in anthropics/anthropic-sdk-csharp, `anthropic-beta` and the helper-telemetry header are comma-joined sets. Code should append to them and de-duplicate, rather than overwrite them or emit a second header line. A merge helper for this already exists in `Anthropic.Core`. Requests should also keep a single `User-Agent`.

Adding the flag was the right instinct. When a helper or adapter emits a feature that needs a beta flag, the guide says to add it automatically, merged with the caller's `Betas`.